`tool_name`, the fields of `input`, and the values in `tool_info` aren't fixed per tool by the Inference hooks protocol (Claude Enterprise only). They can vary by Claude product, by conversation, and over time. An AI security server keeps its tool call rules effective by scanning the whole `input` for sensitive content, denying as soon as any single value matches, and setting a verdict for calls no rule covers. It should also log the `tool_name` and `tool_info` values it receives and review them regularly.